Imagine an administrator whose terminal login to a Claude Console organization stops with `This organization doesn't allow signing in without an API key`. They had used the `ant` CLI flag `--admin`, which puts `org:admin` on top of the scopes a sign-in normally asks for. Rerunning the sign-in commands with a different flag is the fix, at a cost: the token they get can administer the organization, yet it has no ability to call Claude. That flag is `--scope "org:admin"`:

```bash
ant auth login --profile admin --scope "org:admin"
```